MCP Tunnels (private beta) connects Claude to MCP servers in a private network, and its shared responsibility model assigns five duties to the customer. The customer follows Anthropic's guidance, including any later guidance. It secures the tunnel token and the TLS private keys. It configures its MCP servers to use OAuth authentication as described in the MCP spec. It restricts access to gateway hosts and MCP servers to appropriate personnel. Finally, it notifies Anthropic if it suspects the system has been compromised.